**Which part of a turn costs 1.25x?**

Only the new part does. When a Claude agent appends a tool result to a long history, that addition is charged at 1.25x the input price, while the history before it costs at most a tenth of the input price and is processed more quickly. The exact discount depends on the model, so no single figure covers all of them. These are the cache-write and cache-read rates of prompt caching, which reprices resent context without stopping the resending.